"Greeting and general guidance" is the first task for which prompt text is written in Anthropic's car insurance example of a Claude customer support agent. The example proceeds piecemeal: a complex prompt is broken into subsections, and each one is written in turn. For every task, the developer works step by step to define the parts of the prompt that Claude needs in order to do that task well. A prompt built this way is easier to debug, because an individual part can be adjusted quickly.